When laying out a login screen that offers more than one way in, a developer has to decide where the Claude option sits. Anthropic's guidance for Claude Platform OAuth, which is a Beta Service, is to put it next to the application's other sign-in options. The element placed there is the Claude sign-in button, a link carrying the Claude logo and a phrase such as "Continue with Claude".